The "Common Issues" table in the Bio-Research plugin's scvi-tools environment reference pairs four problems with a cause and a fix. `CUDA out of memory` means GPU memory is exhausted, so reduce batch_size or use a smaller model. `No GPU detected` means CUDA is not installed, so install a CUDA toolkit matching PyTorch. `Version mismatch` is a PyTorch/CUDA incompatibility, fixed by reinstalling PyTorch with the correct CUDA version. `Import error scvi` comes from missing dependencies and is fixed with this command:

```bash
pip install scvi-tools[all]
```